# Fallback credit on Claude Platform: an overview

When a Claude model refuses a request, an application can try again on a different model, called the fallback model. Fallback credit is a beta feature of the Messages API that links the two calls. The refusal can carry a credit token in `stop_details.fallback_credit_token`, and the retry redeems that token.

**Models.** The feature, whose beta header is `fallback-credit-2026-07-01`, supports claude-fable-5-2, claude-mythos-5-2, claude-fable-5-1, claude-mythos-5-1, claude-fable-5, claude-opus-5-6, claude-opus-5-5, claude-opus-5, claude-sonnet-5-6 and claude-sonnet-5-5.

**Platforms.** It is in beta on the Claude API, Amazon Bedrock (bedrock-runtime included), Claude Platform on AWS, Microsoft Foundry, and Claude Models on Google Cloud in both the Anthropic managed and the Google managed form. Amazon Bedrock and the Google managed offering have no workspaces, so a token there is bound to your caller identity.

**Betas.** The request that might be refused needs one of four betas, and so does the retry. The two calls may use different ones.

| Beta | Refusal has token fields | Object form of the token and outcome |
| --- | --- | --- |
| `fallback-credit-2026-07-01` | Yes | Yes |
| `fallback-credit-2026-06-01` | Yes | No |
| `server-side-fallback-2026-07-01` | Yes | No |
| `server-side-fallback-2026-06-01` | Yes | No |

The outcome is the `usage.fallback_credit` object, which describes the redemption result for that response. An application that wants to read it has one choice of beta, `fallback-credit-2026-07-01`.

One row of the table has a platform limit. Sending `server-side-fallback-2026-07-01` to Amazon Bedrock or to Claude Models on Google Cloud (Google managed) produces a 400 error.